**29 days, 30 days or until deleted**

Three retention periods on the Claude API map to three features that neither HIPAA readiness nor zero data retention (ZDR, whether Legacy or the beta Enterprise Frontier Safeguards) covers. Twenty-nine days, needed for async storage, belongs to batch processing at `/v1/messages/batches`. Up to 30 days, which comes from code execution containers, belongs to programmatic tool calling through the `code_execution` tool. Retention that lasts until explicit deletion or a configured expiration belongs to the Files API at `/v1/files`.